Claude powers any agentic work at Asana that generates documents or runs complex tasks, according to Anthropic's September 29, 2026 article on how Asana builds human-agent teams. The article illustrates this with three jobs from different teams across the company: answering product questions from a Slack channel, briefing executives on at-risk renewals, and planning engineering cycles with Command, Asana's product for managing large engineering teams.